**New to Claude Code at work. I configured a status line and a custom `@` file picker, saw no error, and neither works. Shouldn't it warn me?**

No warning appears in this situation. When Claude Code restricts `statusLine` or `fileSuggestion` to managed settings (your organization's deployed settings), it silently skips whatever you wrote in your own files. That restriction happens when `allowManagedHooksOnly` is set, when `disableAllHooks` resolves to `true` outside managed settings, or when you start with `--safe-mode`.

What you see next depends on whether the managed settings define the key. If they have no `statusLine`, you get no status line. If they have no `fileSuggestion`, `@` autocomplete goes back to Claude Code's built-in file suggestion.